`/diagnose` is a command in the Monta plugin for Claude, a marketplace plugin for operating EV charging infrastructure. It asks Monta AI why a charge point is failing. The question is based on that charge point's recent failed charges and its recent zero-energy charges, meaning charges in which no energy was delivered.